# How to request zero data retention (ZDR) for Claude

These steps concern Legacy ZDR, Anthropic's legacy zero data retention arrangement. Enterprise Frontier Safeguards (EFS ZDR) is a separate arrangement that is in beta. While it rolls out, read any unqualified "ZDR" in Anthropic's documentation as Legacy ZDR, except inside the Enterprise Frontier Safeguards guide.

**Step 1: Confirm that Anthropic processes your data.** It does on the Claude API (`api.anthropic.com`), Claude in Microsoft Foundry, Claude Platform on AWS, and Claude Models on Google Cloud (Anthropic managed). If you use Amazon Bedrock or Claude Models on Google Cloud (Google managed), your cloud provider is the data processor, so consult that platform's retention and compliance documentation for its equivalent controls.

**Step 2: Contact the right party.**

| Platform | Where to go |
|---|---|
| Claude API | Anthropic sales team |
| Claude Platform on AWS | Your Anthropic account representative |
| Claude Models on Google Cloud (Anthropic managed) | Your Anthropic account representative |
| Claude in Microsoft Foundry | Anthropic's guidance on Legacy ZDR for Foundry, which also says where ZDR is enabled |

**Step 3: List every organization.** On the first three platforms in the table, ZDR is turned on one organization at a time by your Anthropic account team. Other organizations under the same account do not inherit it, and each organization that you create later has to be enabled as well.

**Step 4: Move browser calls to a server.** The Claude API rejects cross-origin (CORS) requests from organizations that have a ZDR arrangement, so front-end code cannot call it directly. A web application has to send its Claude API requests from a back end that you run.